An uploaded bank statement is needed when the connected ledger provides the P&L, AR and AP balances (receivables and payables) and sales totals but no bank balances. In the month-end-prep skill of Anthropic's Small Business plugin, that ledger is MYOB. A P&L and register obtained through reports and SuiteQL come instead from NetSuite, which the skill's documentation describes as common among businesses at the larger end of the small-business segment.